**Can I pass my organization's name to the Compliance API roles endpoint?**

*I tried putting our company name in the URL for listing roles. Is that how it identifies the org?*

No, the List Compliance Roles endpoint in the Claude Compliance API identifies the organization by its UUID. It has exactly one path parameter, `org_uuid`, a string holding that UUID, and the roles returned are those of the organization it names. The value goes between `organizations` and `roles` in the path:

```
GET /v1/compliance/organizations/{org_uuid}/roles
```

In a shell script you might keep the UUID in a variable, giving `https://api.anthropic.com/v1/compliance/organizations/$ORG_UUID/roles`. The endpoint's other two parameters, `limit` and `page`, are optional and belong in the query string.